A person trying to download their Claude chat history from a phone app has to switch platforms, since exports are not possible from Claude for iOS or Claude for Android. The request must come from the Claude web app or from Claude Desktop. In either one, the user opens Settings, goes to Privacy, and clicks the button labeled "Export data".